**"Check for updates" in the SCIM sync section of Claude Enterprise**

"Check for updates" is the button that brings identity provider (IdP) groups into Claude Enterprise. It is in the SCIM sync section of Organization settings > Groups. Clicking it prompts a choice of Groups, Members or Both, and the right selection for group sync is Groups only, since syncing Members can affect provisioning and member access. The IdP groups then appear in the list as SCIM-sourced groups and are assigned to custom roles just like manually created ones.